# Decision guide: which engineering or operations agent can you build right away?

An engineering team working through Anthropic's Agent SDK workshop (anthropics/agent-sdk-workshop) should first ask whether an agent idea fits the workshop's existing tool library or requires writing a new tool. In the entries below, tool categories are the library's named groups of tools, and sub-agents are the helper agents assigned to an idea.

## Buildable with the existing library

- **You suspect that some runbooks are out of date.** Choose the Runbook auditor, which compares runbooks with recent incidents to identify the stale ones. It takes the `ops` and `knowledge` categories and the `verifier` sub-agent.
- **You have an incident to write up.** Choose the Postmortem assistant, which is given an incident and drafts the skeleton of the postmortem. It takes `ops`, `knowledge` and `memory`, with `researcher` and `writer`.
- **Your changelog is hard for people to read.** Choose the Release notes writer, which turns the changelog into human-readable notes. It takes `code` and `knowledge`, with `summarizer` and `writer`.

## Blocked until you add a tool

| If you want | The agent is | First add | Suggested systems |
|---|---|---|---|
| Notifications sent out | Alerting sentry | `send_notification` | Slack, PagerDuty |
| Checks on warehouse data | Data quality monitor | `run_query` | SQL against your warehouse |
| Reviews of code changes | Code reviewer | `get_pr_diff` | GitHub API |
| Analysis of cloud spend | Spend analyzer | `get_cloud_costs` | AWS Cost Explorer, GCP Billing |

Do not assume that the `code` category is enough for the Code reviewer merely because the Release notes writer uses it. The workshop lists `get_pr_diff` as a missing capability, so that tool has to be added before the Code reviewer can be built.